# Code review: per-user labels from a Claude for M365 bootstrap endpoint

**Change under review.** A direct-provider deployment of the Claude for M365 add-in uses a bootstrap endpoint, whose JSON response supplies configuration keys to the add-in. The change labels each user's OpenTelemetry spans with an ID and a team. The submitted response is incorrect:

```json
{
  "otlp_endpoint": "https://otel-collector.example.com",
  "otlp_resource_attributes": {
    "enduser.id": "alice@example.com",
    "team.name": "platform, infra"
  }
}
```

**Blocking: wrong type.** `otlp_resource_attributes` has to be a JSON string. An object or an array is not valid. Flatten it into comma-separated `key=value` pairs.

**Blocking: comma in a value.** Commas separate pairs, so `platform, infra` cannot be a value. Also handle users with no team, because the add-in ignores any pair whose key or value is empty.

Corrected response:

```json
{
  "otlp_endpoint": "https://otel-collector.example.com",
  "otlp_resource_attributes": "enduser.id=alice@example.com,team.name=platform"
}
```

**Approved: the channel.** A value that differs per user belongs in a bootstrap endpoint or an ID token claim. With `entra_sso=1`, each bootstrap request carries the user's Microsoft Entra token, which lets the endpoint answer differently for each user or team. An organization with its own Entra app registration could put the per-user value in an ID token claim instead.

**Caution: reserved names.** If a later change adds a key that the add-in sets itself, for example `service.name`, the custom value wins.

**Caution: scope.** The key can be set through a manifest, ID token claims, or a bootstrap endpoint. Users who sign in with a Claude account are unaffected, since the add-in ignores the key for them. Their collector settings come from the Claude admin console or, for members who sign in through the Enterprise Admin Console, from that console.